**Decision guide: three Proxy Mail QA skills for account emails**

Proxy Mail QA, listed among the plugins in the Claude marketplace, gives an app test inboxes for its sign-up, login-code, magic-link and password-reset emails. Three of its skills, the task-specific parts of the plugin, deal with overlapping sets of account emails. The right one depends on the question being asked. The descriptions below follow the plugin's listing.

**If the goal is to cover every account email the app sends,** choose `account-email-audit`. It triggers each email in the app itself. Its scope takes in sign-up verification and the resend of that verification, password reset, the sign-in code or magic link (an emailed sign-in link), the invite, and the email change message.

**If the goal is a check that can be run again and compared,** choose `auth-regression-pack`. This skill performs a repeatable check of sign-up, password reset and invitation emails together with their links. Link reuse and replaced links are part of what it examines, and each run closes with a report stating what changed.

**If emails are not arriving,** choose `email-delivery-troubleshooting`. It works out why sign-up, verification, login-code, magic-link, password-reset or invite emails fail to show up, and it fixes the cause. Email providers in sandbox or test mode, Amazon SES among them, fall within its coverage.

One difference in scope can settle the choice: email change appears in the description of `account-email-audit`, while the regression pack's description names sign-up, password reset and invitation emails.